**Claude Console**

The Claude Console is Anthropic's management tool for developers who build with the Claude API. It covers three administrative areas of API work: API keys, usage, and billing. A developer calling the Claude API from an application handles the keys for that work in the Console, keeps track of usage there, and deals with billing in the same place. The two products have separate jobs: the Claude API is what a developer builds with, and the Console is where its keys, usage, and billing are managed.